**I just installed a couple of Anthropic's knowledge work plugins. I suppose I now have to switch them on each time I start a session?**

No. Plugins from the anthropics/knowledge-work-plugins repository activate automatically once they are installed. Their skills, which hold the domain knowledge Claude draws on, fire when they're relevant to what you're doing. Their slash commands are available in your session for you to invoke explicitly. With the sales plugin installed, for example, you can type `/sales:call-prep`, and with the data plugin you can type `/data:write-query`.